**I'm fairly new to the Claude API's beta organization endpoints, and I'm building a small report of connector requests. I figured each person shows up only once in the requesters list for a connector, so I can count entries to get a headcount. Is that right?**

Not always. Each entry is a `BetaConnectorRequestRequester` object, which represents one member's request for the connector, listed under its Connector Request. The unit is the request, so a member who asked again after a decision appears once per request. Someone who requested the connector, received a decision and then asked a second time shows up twice. Counting entries therefore gives you the number of requests, which can be higher than the number of distinct members. The object also has no ID, so your report can't key entries on one.